# How to Take an Idea to a Deployed App with Lovable

Lovable is a platform for building apps and websites through conversation. These steps arrange the capabilities described in its Claude Marketplace listing into a working order.

1. **Plan in chat mode.** Chat mode is where Lovable users plan a project before creating it. According to the listing, Claude supplies reasoning in this mode.

2. **Bring a visual reference if you have one.** When you come across an app or website that you love, take a screenshot and upload it. Lovable builds something inspired by the screenshot, and you can then tailor the result to your preferences.

3. **Let the backend be set up for you.** The backend is the part of an app that works behind the interface. The listing describes Lovable's as production-ready and says that four pieces are set up automatically: scalable databases, secure login, file uploads and live updates.

4. **Add AI features where the app needs them.** Chat, image generation and text analysis are the examples given, and the listing says that such features can be added in minutes.

5. **Ship the app.** Lovable is now natively connected to Claude.ai. The listing says that with this connection you can go from an idea to a deployed app, "ideating, building, and shipping in one motion."

Claude appears in two ways across these steps: it brings reasoning to Lovable's own chat mode, and Claude.ai is a product to which Lovable connects natively.